The date parameters of a TRES Finance ledger URL, as the tres-ledger-link skill of the TRES Finance plugin for Claude Code defines them, are `fromDate`, `toDate` and `dateType`. The first two are UTC dates written as `YYYY-MM-DD`. `dateType` accepts `Month to date`, `Year to date`, `Last 30 days`, `Last month`, `Before this month`, `Custom date`, `All time`, `Year` or `Quarters`. It is omitted for the default, `Last 30 days`. An arbitrary range uses `Custom date`, and with `dateType=All%20time` the two dates are ignored and should not be included.

```
fromDate=2026-04-01&toDate=2026-04-30&dateType=Custom%20date
```